"Do we have to throw away our launcher script to give the agent a memory?" asks an engineer at a crossword-construction service. Her host picks up jobs from the command line and starts a sandbox for each puzzle. Now the Claude agent should keep a running list of clues already used.

The launcher can stay. In a self-hosted Claude Managed Agents environment, the `ant` CLI worker does not mount memory stores (files that persist across sessions), but the SDK worker does. Split the roles:

- On the host, keep `ant beta:worker poll --on-work <script>`.
- Inside the per-session sandbox, replace the usual `ant beta:worker run --workdir <dir>` entrypoint with the SDK's `EnvironmentWorker.handle_item()`. It services one already-claimed work item and needs no arguments there.

Memory stores also need a POSIX host with a writable `/mnt/memory`. Linux and macOS qualify. Windows does not, because the worker opens memory files with `O_NOFOLLOW`.